**Q: My homemade MCP client gets `-32602` back, yet the tool arguments look correct. I figured version and capability info only had to be sent once. Is that wrong?**

For Model Context Protocol version `2026-07-28`, yes. Every request has to carry two fields in its `_meta`:

- `io.modelcontextprotocol/protocolVersion`
- `io.modelcontextprotocol/clientCapabilities`

Clients should also include `io.modelcontextprotocol/clientInfo`, although it is not one of the two required fields. A request missing either required field is rejected with error `-32602` (Invalid params).

That code is also returned for many other malformed inputs, so it does not prove that `_meta` is the cause. Inspect the failing request's `_meta` to confirm that both required fields are present.